Whether setup of Anthropic's `ai-governance-legal` plugin starts, resumes or is skipped depends on what the config `CLAUDE.md` holds. A file with neither placeholders nor a pause comment counts as configured, so only `--redo` triggers a new run. The comment `<!-- SETUP PAUSED AT: -->` leads to an offer to continue from the point it marks. `[PLACEHOLDER]` markers without that comment mean the template was never completed, and the user may start fresh or pick up at the placeholders. A missing file starts the interview. This check is part of the `cold-start-interview` skill.